**What goes in the URL when I delete a memory store? The store's name?**

The URL takes the store's ID. The Claude API's beta Delete a Memory Store endpoint has exactly one path parameter, `memory_store_id`, a string that identifies the memory store to delete. These IDs have the form `memstore_...`, so the value you insert should begin with the `memstore_` prefix. The path pattern is:

```
DELETE /v1/memory_stores/{memory_store_id}
```

Check the value carefully before sending it. The store named by `memory_store_id` is deleted along with all its memories and memory versions, and the deletion can't be undone.